Anthropic's curriculum for Claude Code has three durability levels, ordered by how long a feature affects your interactions with Claude. Basic covers prompt clarity, file references and model selection, taught as one clear goal, one agentic run, then review. Middle covers Skills, slash commands and MCPs, and the teaching approach is to shape a repeatable capability. Lasting covers CLAUDE.md, hooks and subagents, where the aim is to shape every session in the repo.